**`ls -la ~/.local/bin/claude`**

This command is the first check when the `claude` command is missing on macOS or Linux. It shows whether the Claude Code installer put the program in place:

```bash
ls -la ~/.local/bin/claude
```

A listing for the file means the program is there, and PATH is the next thing to check. `No such file or directory` means there is no native install. In that case, install Claude Code if you haven't installed it another way. If you used npm, Homebrew, or a Linux package manager, check for conflicting installations instead.